**Which headers does Reveal Tunnel Token accept, and can I skip the beta one?**

*I saw `anthropic-beta` typed as optional for this endpoint, so I was going to leave it off. Anything else I should know about headers?*

Keep it in. The Reveal Tunnel Token endpoint of the Claude API's Tunnels API, `POST /v1/tunnels/{tunnel_id}/reveal_token`, lists three headers: `anthropic-version`, an optional string; `anthropic-beta`, an optional array of AnthropicBeta values; and `anthropic-workspace-id`, an optional string. Although `anthropic-beta` is typed as optional, the Tunnels API is in research preview and requires `anthropic-beta: mcp-tunnels-2026-06-22`. That preview status also means the API may change without a deprecation period. A typical request sends these two:

```
anthropic-version: 2026-10-21
anthropic-beta: mcp-tunnels-2026-06-22
```